Yesterday's session keeps working while today's creation request returns 400: in Claude Managed Agents (beta), one cause of that pattern is a custom tool name. The refusal applies only to new sessions and stops none that exist. To find the culprit, inspect the session's agent as it stands after overrides, then every agent on its roster, then every agent in `workflows.predefined_agents`. The thing to look for is a custom tool named `ant__...`.